Two administrators at a software studio disagree about whether one of their workspaces had review by Anthropic staff switched on or off last month. Amara, one of them, would rather check than rely on memory.

The Claude Compliance API activity feed records each change to a workspace's Anthropic human review setting as `platform_workspace_anthropic_human_review_updated`. She requests it with `GET /v1/compliance/activities` and finds entries like this excerpt:

```json
{
  "type": "platform_workspace_anthropic_human_review_updated",
  "workspace_id": "wrkspc_01HX...",
  "previous_value": false,
  "current_value": true
}
```

`workspace_id` names the workspace. `previous_value` says whether the setting was enabled immediately before the change, and `current_value` says whether it was enabled immediately after, so this entry shows it being enabled. Both booleans are optional and may be null, so Amara's check should allow for them being missing.